Add a Provider is an optional step in setting up the HealthEx connector for Claude, coming after the review of health systems where records were found automatically. The user searches for a clinic name or health system where they received care, and the closest ones appear at the top of the results. They select one and log in, repeating this for each provider added, as many as needed for a complete set of records. The connector is available to Pro, Max, and Ultra users in the United States.